**`maxTurns: 0` versus `maxBudgetUsd: 0` in the Claude Agent SDK**

`maxTurns` / `max_turns` and `maxBudgetUsd` / `max_budget_usd`, the Claude Agent SDK's turn cap and spend cap in TypeScript / Python, read the value `0` in opposite ways. For the turn cap, `0` runs the session without a turn limit, exactly as if the option were unset. For the spend cap, the CLI rejects `0` as an invalid amount at startup, and the session never runs.

```typescript
const unlimitedTurns = { maxTurns: 0 };   // no turn limit
const invalidBudget = { maxBudgetUsd: 0 }; // rejected at startup
```